**SEP-2127 on adding primitives later**

SEP-2127, the Final Model Context Protocol (MCP) proposal for Server Cards created 2026-01-21, argues against listing primitives (tools, resources and prompts) in these static server descriptions too early. Doing so prematurely risks disadvantaging dynamic servers and encouraging clients to rely on information that may be incorrect. It says a follow-on SEP should first address the prerequisites, such as variant enumeration and clear consumer contracts, before primitive advertisement is added.